A pattern pairing an orchestrator with sub-agents, said to extend past coding work, is what one Code with Claude talk sets out to share, together with a candid record of what worked and what missed. The description calls it the Orchestrator + Sub-agent pattern. The talk is primeNumber co-founder Kenta Yamamoto's "Code less, query more with sub-agents and data".